Nadia has a sprained wrist and wants to stop typing. Some days she just needs her words to appear as a prompt; other days, while folding laundry, she wants to hear the answers too. Claude has two separate features for these needs. Dictation converts speech to text so that a person can type prompts by speaking. Voice mode is a full two-way conversation: Nadia speaks to Claude, and Claude speaks back. For entering a long prompt without using her hands, dictation fits. For a back-and-forth she can follow without looking at a screen, voice mode fits, and she starts it by tapping the sound wave symbol. On the mobile apps for iOS and Android, that symbol sits next to the microphone icon in the text input field.